If a scheduled task in Claude Cowork sits waiting for an answer, or completes without using one of its connector tools, a possible cause is an approval requirement on that tool. Either the organization requires approval for it, in which case it can't be allowed for all scheduled runs, or the person set it to **Always ask**. Reviewing the needed connector tools ahead of scheduling reveals these cases.